**Q: I'm looking at the salesforce plugin in Anthropic's claude-tag-plugins repository. What URL do its API calls go to, and which headers do I need?**

The plugin's Salesforce REST API reference, `salesforce/skills/salesforce-api/references/api.md`, sends every request to `${SALESFORCE_INSTANCE_URL}/services/data/vXX.0/`, where `vXX.0` stands for the API version. The reference itself uses `v66.0`, the Spring '26 release, so its base path is `${SALESFORCE_INSTANCE_URL}/services/data/v66.0/`.

Two headers are involved:

```
Authorization: Bearer ${SALESFORCE_ACCESS_TOKEN}
Content-Type: application/json          # on any request with a body
```

The `Authorization` header carries the access token as a bearer token and goes on all requests. `Content-Type: application/json` is added whenever the request has a body.